The `morning-plant-pulse` chain in the Claude for Manufacturing plugin names two metrics: OEE visibility (OEE is overall equipment effectiveness) and supervisor hours. Both are owned by the `daily-production-report` skill, the chain's second member. According to `morning-plant-pulse`, the scheduled delivery is what earns the supervisor hours, because "the report exists before anyone builds it by hand." The plugin does not schedule itself; the host provides the trigger.